Tribe AI used Claude to build a fully functioning prototype overnight for a Fortune 100 retailer, according to CEO Jaclyn Rice Nelson. She said the retailer, a global consumer brand, had come to Anthropic with a high-priority, customer-facing flagship use case backed by senior leadership. Tribe attended a two-day on-site, spent the first day going deep into requirements, and built the prototype that night. The project kicked off within two months of the first conversation.